Rule R6, titled "Invisible modifications," is one of eight differentiation rules in the social studies reference of `k12-lesson-differentiation`, an agent skill that Anthropic includes with Claude for Teachers. The skill adapts an existing lesson into below, at and above tiers. R6 instructs Claude to hold three things constant across those tiers where pedagogically possible: the essential question, the source context and the core task. In the rule's words, "Only the supports differ."